**Q: I heard that our Zoom web SDK app needs a token to join external meetings starting in March 2026. True?**

True. The error-code reference in the Zoom plugin for Claude, in Anthropic's knowledge-work-plugins repository, states that starting March 2, 2026, anonymous joins to external meetings through the Zoom Meeting SDK for Web are blocked. You must provide a valid OBF or ZAK token.

Error `4012` NOT_ALLOW_ANONYMOUS_JOIN means an anonymous join is not allowed. Generate an OBF token via the Zoom API or get the user's ZAK token via `/users/me/zak`, then pass it in the `obfToken` or `zak` join parameter. Error `4013` USER_LEVEL_TOKEN_NOT_HAVE_HOST_ZAK_OBF means the OBF/ZAK token is invalid or missing, so verify that it is not expired or malformed.